An architecture firm wants to know which client job each Claude Enterprise project belongs to. So far, staff have typed a job number into the project name, and a finance developer parses those names with a brittle regular expression.

The Admin API for project tags, which is in beta, offers a structured way to label projects. An Enterprise Admin API key reaches it through two scopes, the named permissions that a key holds. `read:project_tags` reads the organization's tags, each tag's list of values, and the tags set on each project. `write:project_tags` adds values to a tag's list and sets or removes the tags on each project.

When a new job begins, the script can add its number as a value and set it on the right projects. Both scopes act on projects across the organization, private projects included, so the script isn't blind to those.